**478 or 463? Keeping two SWE-bench Pro counts apart**

Claude Opus 5.5 at its default effort appears as both 92.8% and 93.1% in Anthropic's SWE-bench Pro figures, and Claude Fable 5.1 as both 92.3% and 92.4%. Neither is a typo. The subset has 478 problems, and 463 of them have reference solutions that also pass with no network access. Compare numbers only within one count. Neither set of scores is comparable to the public leaderboard.

**Subset results, priced as a customer is billed.** Claude Sonnet 5.5 at its `high` default solved 87.6% for $0.11 USD per solved task. Opus 5.5 solved 87.4% for $0.12 USD at `low` and 92.8% for $0.22 USD at its `medium` default. Fable 5.1 at its `high` default solved 92.3%, in a single run, for $1.19 USD. Default against default, Opus 5.5 cost about a fifth as much per solved task as Fable 5.1; the scores matched inside run-to-run noise, and both models largely saturate the subset.

**The 463-problem count.**

| Model | Effort | Solved | USD per solved task |
| --- | --- | --- | --- |
| Claude Opus 5.5 | default | 93.1% | $0.22 |
| Claude Opus 5.5 | `high` | 95.5% | $0.30 |
| Claude Fable 5.2 | `low` | 94.6% | $0.39 |
| Claude Fable 5.1 | default | 92.4% | $1.17 |

The Fable 5.1 row is the same run recounted over fewer problems. Two readings follow from the table. Fable 5.2 at `low` solved more than Fable 5.1 at its default for about a third of the cost, so a newer model at low effort can outdo its predecessor. And at a similar pass rate, Opus 5.5 still costs less per solved task than Fable 5.2 on these problems.